Halfway through a coding bootcamp, a former librarian notices that she can paste a working menu bar into her projects but cannot say why it was built that way. She wants the reasoning, not another snippet.

Claude.ai, the browser-based interface to Claude, can be asked to explain a responsive approach as well as generate code for it. Anthropic's article "Build responsive web layouts" suggests trying this question: "Why use flexbox with flex-wrap instead of CSS Grid for this navigation?" Flexbox and CSS Grid are two CSS layout methods.

According to the article, Claude.ai answers by breaking down the trade-offs between layout methods: browser support considerations, layout flexibility, and when each approach makes sense for a specific use case. The article says this builds understanding of the underlying principles rather than just copying patterns, which is what the student is missing.